Halfway through updating the scheduled checker for Anthropic's access records, a laundromat payments developer asks what to do with the progress file: reset it, keep it, or back it up?

With `axt-verify`, Anthropic's verifier for the Access Transparency transparency log (beta), the answer is to keep it and, if rollback is possible, copy it first. An upgrade uses the same `--org`, the same `--state` file and the same schedule. Running a release that rebuilds the new leaf version (the log's entry format) on that file clears the failures that the old release reported for that version, and the append-only check continues from where the last run ended.

An earlier release must not be given a state file that a newer release saved. It would report every event waiting for a checkpoint as a verification failure. For rollback, it gets a copy made before the newer release's first run.